**Q: I filled in the OpenTelemetry form under Monitoring in the admin console's Data and privacy settings. That covers everything in Claude Desktop, right? Nothing is arriving from the Code tab.**

That form is for Cowork and applies to Cowork sessions only, so Code tab sessions don't use it. Cowork is the part of Claude Desktop that handles longer agentic work. In a Cowork session on the local machine, the desktop app passes the collector you entered to Claude Code as `OTEL_*` environment variables. This is why the form takes effect there even though Claude Code in that session never fetches admin-console settings. For Code tab telemetry, set `CLAUDE_CODE_ENABLE_TELEMETRY` and the `OTEL_*` variables in the `env` block of your Claude Code managed settings.